"The report just stops mid-sentence, and nothing was raised," reads a bug ticket for a farm-management app. The app is written in Python and streams seasonal crop reports from Claude through the Anthropic SDK's beta tool runner, `client.beta.messages.tool_runner(...)` with `stream=True`. Its developer expected the `except ValueError` block around the runner loop to catch the cut-off report.

In the streaming Python tool runner, a truncated text answer is simply the final message. The `ValueError` guard exists for a different case, namely tool input that cannot be parsed. The cut-off report arrives through `stream.get_final_message()` like any other last turn.

The app should read `stop_reason` on that message and decide what to show the farmer. On any value other than `tool_use` or `pause_turn`, it stops there and does not call `runner.generate_tool_call_response()`, since that method executes the tools.